**Poll for Work: example 200 response**

The Claude API's beta Poll for Work endpoint (`GET /v1/environments/{environment_id}/work/poll`) returns a `BetaSelfHostedWork` object, a unit of work in a self-hosted environment. Its example 200 response, with placeholder values, has `"type": "work"` and `"state": "queued"`:

```json
{
  "id": "id",
  "acknowledged_at": "acknowledged_at",
  "created_at": "created_at",
  "data": {
    "id": "id",
    "type": "session"
  },
  "environment_id": "environment_id",
  "latest_heartbeat_at": "latest_heartbeat_at",
  "metadata": {
    "foo": "string"
  },
  "secret": "secret",
  "started_at": "started_at",
  "state": "queued",
  "stop_requested_at": "stop_requested_at",
  "stopped_at": "stopped_at",
  "type": "work"
}
```

The pre-built environment worker in the SDKs and CLI makes this call automatically.